claude.ai is the sole editing surface for a subset of Claude Tag Bundles: those that the Claude Tag API can't change. A Bundle grants Claude access to GitHub repositories wherever it is attached in Slack. For a Bundle in this subset, an admin edits everything in claude.ai, including the write access list and the read-only list of repositories. The API itself is in beta and available to Claude Enterprise organizations only.